`access_type` set to `application` describes the user profile that a platform creates for a customer who applies to Anthropic for Enterprise Frontier Safeguards (EFS) on Claude Platform. Java and PHP spell the field `accessType`, C# and Go spell it `AccessType`, and the CLI flag is `--access-type`. The platform creates the profile only when the customer doesn't have one yet. A customer who serves Claude to their own customers gets two user profiles.